A freelance translator has a free weekend and a list of eight jobs she might automate with reusable Claude instructions. One of them is subtitling, which no client has asked her for yet. Anthropic's November 19, 2025 guide to creating Skills, custom instructions written in a SKILL.md file, is direct on this point: "Don't write skills speculatively." Skills should be built for real, repeated tasks, and the guide says the best ones solve problems the author encounters regularly.

It supplies a two-question test. Has she done this task at least five times? Will she do it at least ten more times? If yes, a skill makes sense. Subtitling fails the first question. Preparing a terminology glossary, which she has done for dozens of clients and expects to keep doing, passes both.